**PR Steward is on for my organization. What do I click to enable it for an actual repository, and which mode do I start with?**

Open the Claude Ship page and click **Edit** next to the repository. For initial setup, set **Steward** to **Manual (@claude steward)**. In that mode, a person with write access starts PR Steward by commenting `@claude steward` or adding the `claude-pr-steward-watching` label.

While you're editing, set a cap on spending: click **Change** next to **Steward spend cap** and type the amount, which is in US dollars. Turning PR Steward on for the organization and turning it on for the repository are separate steps, so each repository needs this edit.